History tracking, pull-request review and rollback are familiar from software projects, and Agent Skills can have all three. An enterprise gets them by putting its Skills under source control in Git. Little adaptation is required, since each Skill is already a directory, holding `SKILL.md` plus whatever files are bundled with it, and such a directory corresponds naturally to one tracked folder in a repository.